Some developers prefer to open the Claude Managed Agents session viewer themselves rather than have a browser pop up. Anthropic's `ant` CLI launches the browser by default when it serves the Console's viewer locally, and it prints the address too. The printed address is enough to open the page by hand, once and within two minutes, and the server behind it runs until Ctrl+C. The option that suppresses the automatic launch is `--no-browser`, given together with `--web` on `ant beta:sessions connect <session-id>`.